`jar tf <anthropic-java-core jar> | grep -i <term>` is a fast lookup for an unknown name in the Anthropic Java SDK, and `javap` is the alternative. After finding candidates, write the Claude API code and compile it; the error `cannot find symbol` points at any wrong member. Do not compile and run a separate reflection program to list members. Its first build is slow enough that many environments move it to the background, which leaves you in a polling loop.

```
jar tf <anthropic-java-core jar> | grep -i <term>
javap -classpath <jar> com.anthropic.models....
```